After his first test call, a hobbyist has a file named `audio.pcm` and simply wants to listen to it to check that his voice was captured.

For a mono raw PCM file captured from the Zoom Video SDK for Windows, the "Raw Audio Capture" example in the Zoom plugin, part of Anthropic's knowledge-work-plugins repository, plays it with FFplay:

```cmd
ffplay -f s16le -ar 32000 -ac 1 audio.pcm
```

Each flag describes the captured audio. `-f s16le` means signed 16-bit little-endian PCM, `-ar 32000` sets the sample rate to 32000 Hz, and `-ac 1` means mono. If his capture was stereo, he uses `-ac 2` instead. The example lists a wrong sample rate as a common issue, caused by assuming 44100 Hz, so he keeps the rate at 32000.